A `max_tokens` limit sized only for the visible answer on Claude Opus 4.8 has to hold more on Claude Fable 5.2, because there it covers thinking plus response text. The cause is a changed default: Claude Opus 4.8 thinks only when asked, while Claude Fable 5.2 runs adaptive thinking on Messages API requests that carry no `thinking` field. Those extra tokens appear on the bill as output tokens. The control for reducing them is the `effort` parameter, which sets how deeply the model thinks.